Before asking for a draft, a junior in-house lawyer wants to collect everything needed for the directors to approve share options for an existing plan participant without meeting.

Step 1 of the written-consent skill, in the corporate-legal plugin of Anthropic's claude-for-legal repository, is "Identify the action". It tells Claude to ask what the board needs to approve and to gather five things:

- What is being approved, in one sentence.
- Supporting detail, such as the name of an officer being appointed, the amount and price of an equity grant, or the counterparty and value of a contract.
- The effective date, either today or a specific date.
- The signatories, either the full board or a specific committee.
- Any director conflict, meaning a material interest in the action.

For this lawyer, the supporting detail to have ready is the grant amount and price.